A warehouse's restocking agent runs for long stretches, now and then stopping so that a buyer can approve a purchase order. The developer set up a scheduled job that checks every session on a timer, and buyers still find requests that have waited a long while.

Claude Managed Agents (beta) offers webhooks for this: an application can subscribe to webhooks to receive a notification when a session pauses for input. The warehouse can use that notification to alert the buyer in place of the timed check.

One cause of a pause is a tool call whose `evaluated_permission` is `ask`, which happens under the `always_ask` permission policy, or under `auto` when the server reaches no determination. After the buyer decides, the application sends a `user.tool_confirmation` with the tool-use event's ID in `tool_use_id` and `result` set to `"allow"` or `"deny"`.